**Q: To speed up my Databricks tables, I assume I should partition on the column with the most distinct values, like a user ID?**

The `sql-queries` skill in Anthropic's data plugin recommends the opposite: partition by low-cardinality date columns, meaning date columns with relatively few distinct values. Partitioning is one of four Databricks SQL performance tips that the skill gives. The others are to use Delta Lake's `OPTIMIZE` and `ZORDER` for query performance, to leverage the Photon engine for compute-intensive queries, and to use `CACHE TABLE` for datasets that are accessed frequently.